An engineer building a code-review bot on Claude Platform passes a secret into Terraform through an ordinary input variable. The value feeds a write-only argument of the Anthropic Terraform provider (`anthropics/anthropic`). Write-only arguments have names ending in `_wo`, and they carry secrets for vault credentials and for a deployment's GitHub repository. The engineer assumes that this is enough to keep the secret out of saved files.

The variable itself is the gap. A saved plan records the value of every variable that isn't ephemeral, so the secret lands in the plan. Declare each variable that supplies a write-only argument with `ephemeral = true`:

```hcl
variable "repo_secret" {
  ephemeral = true
}
```

The name `repo_secret` is the engineer's own choice. Saved plans should still be treated as secrets after this change.